**Detecting that a workflow run has paused**

When a session in the Claude Managed Agents beta hits its budget, its workflow runs (background executions of agent-written multi-agent programs) pause, and the event stream reports that. The report has two gaps. It gives no reason for the pause, and it may never arrive when the pause came after an interrupt. A client therefore cannot conclude from silence that a run is still working. The event in question is `workflow_run.status_idle`.